The `inference.provider` setting of a self-hosted Claude Managed Agents server chooses where model calls go, and it also determines what you do to use a model newer than the server's release. With `anthropic` or `bedrock`, usually nothing is needed. With `vertex` or `foundry`, the model goes into `model_id_overrides`. With `gateway`, it goes into `model_map`. Whenever you change a setting for the newer model, restart your servers afterward.